**Where fixed thinking budgets stop working**

Claude Opus 4.6 and Claude Sonnet 4.6 mark the boundary for setting a token budget on extended thinking. On those two models the practice is deprecated. Past them it is rejected outright: Opus 4.7 and later, Sonnet 5 and later, and Fable and Mythos 5, 5.1 and 5.2 all answer with HTTP 400 when a Messages API request includes one. The parameter in question is `budget_tokens`. Code that targets any of these models, including the two 4.6 versions, should drop it and send adaptive thinking:

```json
"thinking": {"type": "adaptive"}
```